# Worked Example: Triaging Claude Model IDs in an Inherited Codebase

A developer takes over an old support-ticket service that calls the Claude API. Searching the repository turns up seven model IDs, and each one gets checked against Anthropic's model status table for Anthropic-operated platforms.

| ID found | State | Deprecated | Retired |
| --- | --- | --- | --- |
| `claude-3-haiku-20240307` | Retired | February 19, 2026 | April 20, 2026 |
| `claude-3-5-haiku-20241022` | Retired | December 19, 2025 | February 19, 2026 |
| `claude-3-7-sonnet-20250219` | Retired | October 28, 2025 | February 19, 2026 |
| `claude-sonnet-4-20250514` | Retired | April 14, 2026 | June 15, 2026 |
| `claude-opus-4-20250514` | Retired | April 14, 2026 | June 15, 2026 |
| `claude-opus-4-1-20250805` | Retired | June 5, 2026 | August 5, 2026 |
| `claude-sonnet-4-5-20250929` | Retired | September 30, 2026 | November 30, 2026 |

All seven are retired, meaning no longer available. Any code path that still sends one of them to the Messages API on the Claude API gets a 404 `not_found_error`, so these lines are broken rather than merely outdated.

To keep the two Haiku call sites in the Haiku family, the developer has two active candidates. `claude-haiku-5-5` has a tentative retirement not sooner than October 7, 2027, while `claude-haiku-4-5-20251001` is listed as not sooner than October 15, 2026. The developer tests `claude-haiku-5-5` first because its earliest date is almost a year later.

A repository search shows only what this codebase contains. To see what the team's API keys have really been calling, the developer opens the Usage page in Claude Console (platform.claude.com/spending/api-usage), clicks **Export**, and reads the downloaded CSV. It breaks usage down by API key and model, which exposes any other script still relying on a deprecated model.